**Q: We have a subpoena for records tied to a Claude account. Should I send it with my first email to Anthropic, or hold it until someone asks?**

Attach it to the request. Anthropic asks law enforcement agents to attach any relevant documentation when they email a request for records, and it gives a subpoena and a warrant as examples. They are examples only, so other documentation relevant to the inquiry belongs with the request too.

The attachment goes alongside the written details: your agency's name and location, the contact person's name and phone number, the agency's official request email address, and the description and matter type of the legal inquiry. This route is for agents who are authorized to gather evidence in connection with an official investigation.